**Are there special conflict rules to learn for `wag` credentials, say when two vaults on one session both cover the same MCP server?**

There are none. A workload authorization grant (`wag`) credential, the beta credential type that lets a Claude Managed Agents agent call an MCP server under its own identity, follows the same rules as every other MCP credential when more than one credential matches a server. That holds for both situations: duplicates inside a single vault, and matches across several vaults that a session references.

A session uses one credential for each server URL, so when two vaults hold credentials for different accounts on the same URL, reference only the vault you want.